Whether a Claude model is still active, and what Anthropic has committed to about its retirement, can be looked up in one place for all models. A team that runs Claude Mythos 5 next to Claude Sonnet 5.6 and Claude Haiku 5.5 can check the lifecycle status and retirement commitments of all three there. That Claude Platform page is called "Model deprecations", and its URL is https://platform.claude.com/docs/en/about-claude/model-deprecations.